**`<content>` tags in the Claude Cookbook summarization prompt**

The `<content>` tags enclose the fetched web page inside the prompt that the Claude Cookbook recipe "Summarizing web page content with Claude Haiku" sends to the Claude API. The instruction to summarize comes after the closing tag. In the recipe's Python code, `page_content` holds the downloaded page, and the finished prompt becomes a single message with the `user` role:

```python
prompt = (
    f"<content>{page_content}</content>Please produce a concise summary of the web page content."
)
messages = [{"role": "user", "content": prompt}]
```

The `messages` list then goes into the request to Claude Haiku (`claude-haiku-5-5`).